"Video stuck at 360p" appears twice in the troubleshooting table of the HD video resolution guide in the Zoom plugin for Claude, once for each cause. The first cause is a container that is too small, solved by resizing it to at least 1280×720. The second is missing SharedArrayBuffer headers, solved by adding the COOP/COEP headers to the server:

```
Cross-Origin-Opener-Policy: same-origin
Cross-Origin-Embedder-Policy: require-corp
```